`betas` is the only optional argument of the `anthropic_beta_claude_tag_bundle_target` data source in the Anthropic Terraform provider. Its type is List of String, and its entries are values to send in the `anthropic-beta` header. They are additions: `experimental-claude-tag-2026-10-21` is always sent, and the values in the provider's own `betas` are sent as well. The data source reads one Bundle attached to one Slack channel or workspace.

```hcl
data "anthropic_beta_claude_tag_bundle_target" "example" {
  bundle_id = "capp_..."
  target_id = "btgt_..."
  betas     = ["..."]
}
```